Task 2 of Anthropic's initiating-coverage skill has a separate path for private companies. Claude is told to gather available data: financial statements if available, press releases with revenue figures, funding announcements, and industry estimates or comparable company data. From these it creates a simplified historical file with estimated revenue (if available), estimated margins (from comparables if needed), and key ratios and metrics. All assumptions and sources are to be documented.